Beatriz, the office manager at a plumbing company, has been doing her QuickBooks work inside Claude for a while. She notices that the connection she uses now has a bracketed label in front of its name and wants to know if her workflow is about to stop.

The Intuit QuickBooks listing on claude.com answers this directly. It says that "[Retiring] Intuit QuickBooks will be deprecated in January." Anyone using that version is told to connect Intuit QuickBooks in order to migrate and keep using QuickBooks in Claude. The two names differ only by the "[Retiring]" prefix, so Beatriz should check which one she has. If hers carries the prefix, her step is to connect Intuit QuickBooks, the one without it.